Before rolling a command guard out to her team, Mei, a QA engineer, wants proof that a broken guard really stops Claude Code. Her guard is a `PreToolUse` hook on Bash, meaning it runs before each Bash tool call. It starts `check-command.js` through `"command": "node"` and `args`, and sets `"onFailure": "block"` (Claude Code v2.1.295 or later).

The test is to leave the script missing and ask Claude to run something harmless such as `ls`. Claude Code blocks the call and reports an error like this:

```text
PreToolUse:Bash hook error: [node ${CLAUDE_PROJECT_DIR}/.claude/hooks/check-command.js]: failed; blocking because onFailure is "block"
Error: Cannot find module '/path/to/project/.claude/hooks/check-command.js'
```

If the hook had run out of time, the message would say `timed out` in place of `failed`; with Code Mode, `PreToolUse` timeouts work differently. With `onFailure` unset, the missing script is only a non-blocking error, and `ls` runs.